A practice profile that says "EU AI Act in scope" while also showing "no systems flagged for the EU" contradicts itself, as does one that combines "everything goes to the GC" escalation with an aggressive risk posture. If an edit would create such a conflict, Claude is instructed to raise it and ask the user which of the two to keep. The instruction is a guardrail of `/ai-governance-legal:customize`, in the AI Governance plugin of Anthropic's claude-for-legal repository.